A test question about bus arrivals went out a moment ago, and the developer at the transit app company finds no request in his terminal. He reused his earlier log command, which reads a different container.

The two log checks for a Claude Enterprise MCP tunnel on Kubernetes share the namespace, the gateway label and `--prefix --tail=-1`. The container after `-c` separates them. The connection check reads `tunnel-client`:

```bash
kubectl -n mcp-tunnel logs -l app.kubernetes.io/component=gateway -c tunnel-client --prefix --tail=-1 |
  grep -E "relay authenticated|at capacity"
```

The tool-call check reads `mcp-proxy`, the stack's proxy:

```bash
kubectl -n mcp-tunnel logs -l app.kubernetes.io/component=gateway \
  -c mcp-proxy --prefix --tail=-1 --since=2m | grep "request completed"
```

Note `--since=2m` in the second command. It has to run within 2 minutes of the call, so after a longer delay, have the member ask Claude to use the tool again.